**Q: My script runs `claude -p` to continue a session that was started on a different account, and now it just stops. We have telemetry turned off. What happened?**

Claude Code 2.1.359 (January 5, 2027) added account-switch checks that apply when telemetry or feature flags are off. Under those conditions, `claude -p` began stopping before it continues another account's session, unless you pass `--allow-account-switch`:

```
claude -p --continue --allow-account-switch
```

Sessions in the terminal got a related check. With telemetry or feature flags off, Claude Code began asking before a terminal session continues on another account. Setting `CLAUDE_CODE_DISABLE_ACCOUNT_DIALOG=1` turns that question off. For your script, the flag is the control to use, while the environment variable covers the terminal question.